**Review Checklist for a Small-Business Plugin Artifact**

These checks apply the artifact style guide of Anthropic's small-business plugin (anthropics/knowledge-work-plugins) to an artifact, the HTML page that a skill publishes for a business owner.

**Fonts come from the permitted host.** According to the guide, Google Fonts is the one host that the Artifact sandbox allows. The page loads the three house families, Zilla Slab for `--font-display`, Public Sans for `--font-body` and IBM Plex Mono for `--font-mono`, with these tags:

```html
<link rel="preconnect" href="https://fonts.googleapis.com">
<link href="https://fonts.googleapis.com/css2?family=Zilla+Slab:wght@500;600&family=Public+Sans:wght@400;500;600&family=IBM+Plex+Mono:wght@500&display=swap" rel="stylesheet">
```

A brand font that Google Fonts lacks is not forced past the CSP (content security policy). The house default stays, since a working substitute is better than a silent loading failure.

**Both dark-mode rules are present.** The guide's CSS sets the dark palette in a `@media (prefers-color-scheme: dark)` block on `:root:not([data-theme="light"])`, and again under `:root[data-theme="dark"]`. The two carry the same values, such as `--paper` at #14201C.

**Amounts show a currency code.** Each one carries the business's ISO code, in the form `GBP 1,240`, read from the `## Business context` block that stores the business profile, per `shared/currency-and-locale.md`. The `USD` figures in the guide's examples illustrate shape only.

**The page earns its place.** It should be something the owner will refer back to, print, hand over or paste from, and the short answer should still appear in chat.

**The HTML is handed over once.** The working .html file is scaffolding and is neither attached nor offered as a download. A companion file is acceptable only when it is a different format that the skill already promises, such as an XLSX workbook, DOCX redline or PDF packet.